# Comparing the three location components in Amadeus Travel Builder

The Amadeus Travel Builder plugin for Claude has three components that deal with places: `airport-city-search`, `city-search` and `nearest-airports`. All three are for writing application code on the Amadeus Travel Builder APIs. They differ in what they take in and what they give back.

| Component | Input | Result | Scope or ranking |
|---|---|---|---|
| `airport-city-search` | A keyword: a name or an IATA code | Airports and cities together | Ranked by traveler traffic |
| `city-search` | A typed city keyword | Cities with coordinates, plus the IATA city code when the city has one | Optionally scoped to a country |
| `nearest-airports` | A latitude/longitude coordinate | Airports within a radius | Configurable radius up to 500 km, with ranking by relevance |

Two of the three start from text. `airport-city-search` is meant for a unified typeahead, meaning one search field that suggests matches as the user types, and it searches airports and cities at once. `city-search` matches the keyword to cities and can be narrowed to one country. An app built with it should allow for a city that comes back with coordinates but no IATA city code, since the code is returned only when one exists.

The third starts from geography. `nearest-airports` turns a latitude and longitude into the airports around that point, and the radius can be set as far out as 500 km.